Why would one Go program end up with two packages named `aws`? It happens when the program uses `github.com/aws/aws-sdk-go-v2/aws` and also adds the Anthropic Go SDK's beta client for Claude Platform on AWS, whose import path finishes with the same word. Renaming the Anthropic package at import time removes the collision, and the alias used for it is `anthropicaws`:

```go
import anthropicaws "github.com/anthropics/anthropic-sdk-go/v2/aws"
```